**Q: I'm packaging an MCP server as a Claude Desktop marketplace plugin so it can run on our SSH hosts. Can I just drop the service password into the plugin's `.mcp.json`?**

Consider how far it travels first. A secret in the plugin's `.mcp.json` file reaches every device that installs the plugin. It also reaches every host where a user starts an SSH remote session, since Claude Desktop copies the plugin there. Moving the password into the plugin's `hooks` directory doesn't contain it either, because a secret in that directory can reach the same devices and hosts. Put a secret in either place only if all of those machines may hold it.